**`validate_action`: a pre-execution check in Python**

`validate_action(action_type, params)` is an example of the check an application should make before running an action that Claude requests through the computer use tool. The goal is to confirm that the action is safe and valid. This Python version tests `left_click` coordinates against the display size and returns a flag with an optional error message:

```python
display_width, display_height = 1024, 768


def validate_action(action_type, params):
    if action_type == "left_click" and "coordinate" in params:
        x, y = params["coordinate"]
        if not (0 <= x < display_width and 0 <= y < display_height):
            return False, "Coordinates out of bounds"
    return True, None
```